Residents text a city's recycling bot to ask which bin an item belongs in. The Rust service behind it sends the same lengthy sorting rules to `claude-opus-5-6` each time, and the developer has been timing responses with a stopwatch to guess whether the rules get reused.

The response already reports it. With prompt caching on the Claude API, the rules go in as a system prompt block that carries a `cache_control` marker. In the beta Rust SDK, build a `TextBlockParam`, mark it, and hand it to `params.system(...)` inside an array:

```rust
use anthropic::types::messages::{CacheControl, TextBlockParam};

let system = TextBlockParam::new(sorting_rules).cache_control(CacheControl::ephemeral());
let message = client.messages().create(params.system([system])).await?;
println!("Read from cache: {:?}", message.usage.cache_read_input_tokens);
```

The `cache_read_input_tokens` field on `message.usage` counts the input tokens read from the cache, which is the figure to check for a cache hit.